**Incident review: a raised workspace rate limit that changed nothing**

*Background.* In this hypothetical review, a team runs a nightly document job against the Claude API in its own workspace, a subdivision of the organization with separately configurable limits. The job was running up against its rate limit.

*What was tried.* An engineer used the Rate Limits API, which can set workspace rate limits programmatically, to enter a value larger than the organization's own limit. The API stored the value. The job's throughput stayed where it was.

*Checks performed.*
- The engineer read the `anthropic-workspace-id` header on the job's responses. That ID shows which workspace's usage, cost and rate limits a request counted toward, and it was the expected one. It also agreed with the `workspace_id` field in the Usage and Cost Analytics API rows for the job's traffic.
- The engineer then read the current organization and workspace rate limits, which the Rate Limits API also provides, and compared them.

*Finding.* The workspace had no custom limit before the change, and an unset workspace limit already equals the organization's. A workspace value above the organization's is kept on record, but the lower of the two numbers is the one enforced.

*Follow-up.*
1. Stop treating a stored value as proof of an effective limit.
2. Remember that organization-wide limits always apply, even when the workspace limits sum to a larger figure.
3. Consider lowering the limits of other workspaces so that they stay below the organization's. In the Claude Console, open `platform.claude.com/spending/rate-limits`, select a workspace from the **Workspace** dropdown and click **Edit** next to a model. The limits cover requests per minute, input tokens per minute or output tokens per minute.